The Claude API's Add Federation Rule Workspace endpoint (`POST /v1/organizations/federation_rules/{federation_rule_id}/workspaces`), which enables a workload identity federation rule for a workspace, requires an OAuth access token with the `org:admin` scope. That token has two possible origins: a workload identity federation rule, or the login command shown below. Admin API keys are not accepted by this endpoint.

```bash
ant auth login --scope org:admin
```